**Reading the MCP changelog for retirements**

Aiyana writes a short internal digest each time a new Model Context Protocol (MCP) specification revision appears. Her script collects entries under three headings, Major, Minor, and Other, and a colleague complains that the digest never mentions features on their way out.

The script skips two headings. In the MCP specification's `changelog.mdx`, "Deprecated" and "Removed" are standing changelog headings alongside Major, Minor, and Other. A deprecation is recorded under "Deprecated" in the changelog of the revision that carries it. When Core Maintainers remove a feature, the removal is recorded under "Removed".

Aiyana should extend her script to read all five headings. Entries under "Deprecated" tell her readers which features remain in the specification but are scheduled for removal, and entries under "Removed" tell them which features have been deleted.